After a Zoom town hall, a city council clerk needs to record who attended, how the poll went and which questions came in. Her colleague in IT offers to script it and asks which calls cover a single meeting.

In the Zoom Meetings API, as listed in the Meetings reference of the Zoom plugin for Claude, per-meeting reports hang off one path keyed by the meeting's ID. The base path returns the meeting detail report, and four subpaths return narrower reports:

```
GET /report/meetings/{meetingId}               reportMeetingDetails
GET /report/meetings/{meetingId}/participants  reportMeetingParticipants
GET /report/meetings/{meetingId}/polls         reportMeetingPolls
GET /report/meetings/{meetingId}/qa            reportMeetingQA
GET /report/meetings/{meetingId}/survey        reportMeetingSurvey
```

The name after each path is its operation ID. For the clerk's record, the script calls `/participants`, `/polls` and `/qa`, each prefixed with the base URL `https://api.zoom.us/v2`.